**Custom instructions for a Claude Tag gateway**

A scope's custom instructions are where you tell Claude Tag that a gateway exists. Connecting the gateway, a service you run between Claude and internal systems, isn't enough on its own, so add a line like this:

```text
Internal APIs are behind https://gateway.example.com. Call GET /list-services there to see what is available.
```

Anthropic's sample gateway serves `GET /list-services` for exactly this use. Naming an OpenAPI document in the instructions is an alternative that also works.